A database connection from a sandboxed Claude Code command can fail even though you added the host to your allowed domains. With Bash sandboxing, a command has no direct network access by default and has to go through a proxy on your computer. Most database drivers pay no attention to the environment variables of that sandbox network proxy, such as `HTTPS_PROXY`, so they can't reach even a permitted host.